Residents ask a civic assistant about their city's spending by sharing links from its open data portal. The annual budget PDF fails to load in a long conversation, and so does a ZIP archive of invoices. Both results show `content_too_large`.

The web fetch tool on the Claude API returns this code in two cases. One is a fetched PDF that would push the request past the PDF page or size limits. PDFs and images already in the conversation count toward those limits, so removing earlier ones can let the budget through.

The other case is content that isn't text, HTML or PDF, like the ZIP file, when the API estimates it won't fit in the remaining context window. That check does not apply to fetches from dynamic filtering, where Claude runs code to filter content before it reaches the context.

`max_content_tokens` limits text content only, not binary content such as PDFs.